Someone who only needs to invite and manage members in Claude Enterprise can do so with the Admin role, which doesn't extend to billing. Among the built-in admin roles, editing caps or viewing billing takes Owner or above. One admin action stays out of an Owner's reach: granting or removing the Primary Owner role. The admin role able to do that, along with everything else listed here, is Primary Owner.